Allium's connector for Claude lets users save blockchain results as Explorer queries, and its marketplace listing names eight Explorer tools. Five concern queries and three concern visuals.

Queries:
```
create_explorer_query
get_explorer_query
list_explorer_queries
run_explorer_query
delete_explorer_query
```

Visuals:
```
create_explorer_visual
get_explorer_visual
delete_explorer_visual
```

The query group has list and run tools alongside create, get, and delete, while the visual group has create, get, and delete.